An engineer has spent months tuning rules so that her team gets fewer false alarms, yet the analysts still cannot keep up. She wonders whether more scripts would close the gap. Jack Naglieri, founder of the cloud security monitoring company Panther, addressed this problem in Anthropic's Panther case study. "While detection engineering helped tame the noise, we still have a fundamental challenge: analyzing massive volumes of security signals at human speed," he said. He then drew a line between two kinds of tooling: "Traditional automation follows predetermined paths, while AI agents can adapt, learn, and make informed decisions based on the broader context and history of your environment." Panther's own AI agent is powered by Claude in Amazon Bedrock.